**Q: I'm new to this and came across something called "Amplitude" in the Claude marketplace. What is it for?**

It is a connector that lets you work with your Amplitude data from Claude. The listing on claude.com, at https://claude.com/marketplace/plugins/amplitude-connector, sums it up in one line: "Search, access, and get insights on your Amplitude data." The listing describes Amplitude as a behavior analytics and experimentation platform and says that the connector links your AI workflows to that platform. It presents three purposes: searching your Amplitude data, accessing it and getting insights on it. The page has an "Add to Claude" button, which opens in a new tab, and a list of the tools that the connector provides.